**How long do we go without new risk detection checks after a crash? The server died during a check that began at 02:00.**

Until about 22:00 the same day. On a self-hosted Claude Managed Agents server, a check that was running when the server crashed blocks new checks, and it clears 20 hours after it started. Count from the check's start time, not from the crash or from the moment the server came back.

During that window, the server log can show `waits for an open run`, and the old check looks as if it never finishes. The fix is to wait. Turning risk detection off and on again doesn't clear the leftover check any sooner.